**Claude for M365 retention limits for data on the device**

Claude for M365 applies no expiry by age to the data that it stores on a user's device, with one exception: the sensitivity label list. Administrators have no configurable retention window for this data, and the add-in does not inherit custom data retention settings configured for the organization. Where policy requires a retention limit, the practical control is the device profile lifecycle, such as roaming-profile cleanup or reimaging, rather than a setting in the add-in.